The `jti` claim on an identity token affects how a workload should run the `ant` CLI under Claude Workload Identity Federation. By default, Anthropic accepts a token carrying that claim only once, and GitHub Actions tokens carry it. Flags and environment variables make every `ant` command exchange the identity token again, so a second command presenting the same token is rejected. A workload with more than one command should use a federation profile, which caches the access token between commands.